# Design note: why a bad tenant allowlist header fails loudly

Tenant restrictions in Claude for Government depend on one request header, `Anthropic-Allowed-Tenant-Ids`, which an agency's network proxy adds to outbound traffic. Its value is a comma-separated list of the tenant IDs that may be reached from that network.

If a broken header were ignored, a proxy mistake would let every tenant through without anyone noticing. Claude for Government rejects the request instead, with HTTP 400 and the error code `tenant_restriction_header_invalid`, so the misconfiguration becomes visible.

Four conditions produce that rejection:

1. **No usable content.** The header exists, but its value is empty or consists only of whitespace or commas.
2. **A bad entry.** At least one value in the list is not a valid tenant ID. A tenant ID is `umb_` followed by a lowercase UUID with dashes. The prefix is optional, but an uppercase or mixed-case UUID is invalid.
3. **Too many entries.** The list holds more than 64 tenant IDs.
4. **Duplicate headers.** The request arrives with more than one `Anthropic-Allowed-Tenant-Ids` header.

An absent header is treated very differently from an empty one. A request that carries no such header is not restricted at all, because the header's presence is what activates the feature. A request that carries the header with nothing in it receives the 400.

A well-formed value for two tenants uses a single header line:

```text
Anthropic-Allowed-Tenant-Ids: umb_00000000-0000-4000-8000-000000000000, umb_11111111-1111-4111-8111-111111111111
```